To highlight quoted passages, a beekeeping cooperative's Q&A tool asks Claude to repeat each quote and then runs its own string search over the originals to guess the location. The guess is wrong whenever a sentence appears twice.

Citations in the Claude API supply both the quote and its position. In the C# SDK, all four of these citation types expose the quoted passage as `CitedText`, while the position fields vary:

- `CitationCharLocation` (plain text): `StartCharIndex`, `EndCharIndex`
- `CitationPageLocation` (PDFs): `StartPageNumber`, `EndPageNumber`
- `CitationContentBlockLocation` (custom content documents): `StartBlockIndex`, `EndBlockIndex`
- `CitationsSearchResultLocation` (`search_result` blocks): `Source`

With citations enabled on each document, the tool can build a label for every `citation` in a text block's `Citations`:

```csharp
switch (citation.Value)
{
    case CitationCharLocation c:
        Console.WriteLine($"{c.CitedText} (chars {c.StartCharIndex}-{c.EndCharIndex})"); break;
    case CitationPageLocation p:
        Console.WriteLine($"{p.CitedText} (pages {p.StartPageNumber}-{p.EndPageNumber})"); break;
    case CitationContentBlockLocation b:
        Console.WriteLine($"{b.CitedText} (blocks {b.StartBlockIndex}-{b.EndBlockIndex})"); break;
    case CitationsSearchResultLocation s:
        Console.WriteLine($"{s.CitedText} ({s.Source})"); break;
}
```